**Big picture, please: in what order do the pieces of Claude Managed Agents get created from TypeScript, and how do they connect?**

Three calls under the SDK's `client.beta` namespace are involved. `client.beta.environments.create` gives you an environment, `client.beta.agents.create` gives you an agent, and `client.beta.sessions.create` ties the two together. The session points at the agent through its `agent` field and at the environment through `environment_id`:

```typescript
const session = await client.beta.sessions.create({
  agent: agent.id,
  environment_id: environment.id,
  async_tools: { type: "enabled" },
});
```

Here `agent` and `environment` are the objects that the first two calls returned. A session needs an agent that already exists, so `agents.create()` always runs earlier than `sessions.create()`. Agents persist, which means the agent can be created once and its ID reused for many sessions.